Plant labels at a garden nursery are printed from a desktop program. The developer automating it with Claude Opus 5.6 never wrote code for magnified views, and she assumed such requests would arrive only if she opted in. Then one appeared in testing.

The computer toolset, the current form of computer use on the Claude API, works the other way around. It groups 17 member tools, and when the entry has no `configs` map, all of them are enabled, `zoom` included.

She can implement `zoom`, whose result needs an image, or turn the member off. The optional `configs` map, keyed by member name, does the latter:

```json
{"type": "computer_toolset_20260801", "configs": {"zoom": {"enabled": false}}}
```

The other 16 members stay on. The entry still has no `name` or display dimensions, and the GA toolset needs no beta header.